The data quality report of the Claude for Manufacturing data-consolidate skill gives each mismatch class that fired a block of its own. A block contains five items: the class name in plain language rather than its number; how many records the class affects and how many would join if the fix were applied; two or three real example rows, shown before and after; the proposed correction, or an explicit statement that the class has no automatic fix; and one line on what it means for the plant.